The verify role is named in one failure of the Admin API's activate request for Amazon S3 External Storage (customer-owned storage, Enterprise Frontier Safeguards beta): the first `message` in `failed_checks` starts "Anthropic could not assume the verify role". Check your IAM role names first. Fixed names, like `anthropic-efs-ingest`, fail this check on a new bucket; delete that External Storage, register a new bucket name, and use Anthropic's setup file. Otherwise, confirm your setup was created from that file. Last, see whether an AWS organization policy is blocking Anthropic.